Turning an ordinary TypeScript chat call into one whose earlier context gets summarized server-side starts with moving from `client.messages.create` to the beta namespace. The model must be Fable / Mythos 5/5.1/5.2, Opus 4.6+ or Sonnet 4.6+. Two similar strings follow, and they are spelled differently: the beta flag uses hyphens (`compact-2026-01-12`), while the edit type uses an underscore (`compact_20260112`). Together they enable compaction, a beta Claude API feature.

```typescript
const response = await client.beta.messages.create({
  model: "claude-opus-5-6",
  max_tokens: 16000,
  messages,
  betas: ["compact-2026-01-12"],
  context_management: {
    edits: [{ type: "compact_20260112" }],
  },
});
```